**Why the chat box suddenly returns 400**

Travel agents type follow-up requests into an itinerary planner while it compares hotels in the background. Occasionally a message bounces with a 400 error, and the developer's blind retry loop doesn't help.

The planner runs on Claude Managed Agents, a beta feature, and the comparison is a workflow run, meaning the execution of a program that the agent wrote to run many agents. A session goes `idle` with the stop reason `requires_action` when no thread is working and a thread waits on the client. In that state a `user.message` returns 400.

The fix is ordering. The client first answers the waiting calls, with `user.tool_confirmation` for a call that asks for confirmation or `user.custom_tool_result` for an allowed custom tool call, and then sends the traveler's request. One exception exists: a session with async tools can accept the message while calls are open.